A pet-insurance comparison site runs three agents that were built at different times, on `claude-haiku-4-5-20251001`, `claude-opus-4-7` and `claude-sonnet-5-5`. The developer wants them to cooperate in one session and checks whether any must move to another model first.

None must. Multiagent orchestration in Claude Managed Agents (beta, header `managed-agents-2026-04-01`), in which one agent coordinates others, supports all three. The complete list of supported models is:

- **Opus:** `claude-opus-5-6`, `claude-opus-5-5`, `claude-opus-5`, `claude-opus-4-8`, `claude-opus-4-7`, `claude-opus-4-6`, `claude-opus-4-5-20251101`
- **Sonnet:** `claude-sonnet-5-6`, `claude-sonnet-5-5`, `claude-sonnet-5`, `claude-sonnet-4-6`
- **Haiku:** `claude-haiku-5-5`, `claude-haiku-4-5-20251001`
- **Fable:** `claude-fable-5-2`, `claude-fable-5-1`, `claude-fable-5`
- **Mythos:** `claude-mythos-5-2`, `claude-mythos-5-1`, `claude-mythos-5`, `claude-mythos-preview`

Two IDs carry a date suffix, `claude-haiku-4-5-20251001` and `claude-opus-4-5-20251101`. Platform limits are a separate check: on Amazon Bedrock, the agent's `multiagent` block takes only the `coordinator` type, and advisor models are not available.